The 45-day window for responding under the CCPA, found at § 1798.130(a)(2), is treated as a concept stable enough that it is unlikely to have changed. When Claude cites it from model knowledge while running the dsar-response skill of Anthropic's privacy-legal plugin, it is an example of the `[settled]` tier. Citations in that tier rank lower for checking, but they are still to be verified before anything is filed.